`anthropic-efs-transcripts` is the source identity (the label for a role session's job) under which Anthropic calls `s3:PutObject` on `transcripts/*` in a customer-held Amazon S3 bucket for Claude Platform's Enterprise Frontier Safeguards (EFS). The write must request SSE-KMS and give the full ARN of the CloudFormation stack's key, `RetentionKey`, so each transcript is encrypted under it. It must also carry `If-None-Match`, which makes S3 refuse a name already in use.

```yaml
Condition:
  StringEquals:
    aws:SourceIdentity: anthropic-efs-transcripts
    s3:x-amz-server-side-encryption: aws:kms
    s3:x-amz-server-side-encryption-aws-kms-key-id: {"Fn::GetAtt": [RetentionKey, Arn]}
  "Null":
    s3:if-none-match: "false"
```